**Rehosting is the quickest route for COBOL, so I figure that's also where the biggest payoff is. Right?**

No. Anthropic's article on COBOL modernization does call rehosting (moving COBOL unchanged to cheaper infrastructure) fast, but it notes that the maintainability problem remains afterward. Of the four approaches it names, which are rehosting, refactoring, rewriting and replacing, Anthropic assigns the highest payoff to rewriting the COBOL in a modern language like Java or Python. Rewriting has also, historically, carried the highest cost and risk. Anthropic's view is that the economics of the rewrite path are what AI changes most.